The agents, sessions and environments endpoints of the Managed Agents API share one set of data handling terms:

```text
/v1/agents
/v1/sessions
/v1/environments
```

All three are not eligible for HIPAA. They are also not eligible for zero data retention (ZDR), with an exception for self-hosted Managed Agents under Legacy ZDR. Claude Managed Agents is in beta on the Claude API and Claude Platform on AWS and requires the `managed-agents-2026-04-01` beta header.